Deleting every piece of process scaffolding from a dated prompt opener left one Claude agent's bill no lower in a measured cost-reduction experiment. The opening text was not what set the price of a run. The spend was tied to how many turns the agent took and how large its context became along the way. Before expecting a prompt trim to pay off, a developer should consider that per-run cost may be bound by turn count and context growth.